Fragments are all that a Claude API stream offers of a tool's input while the response is in progress. An inventory lookup that needs usable arguments should take the parsed version, which the Anthropic Ruby SDK places in the accumulated message. On a stream created with `tools:`, loop over that message's `content`, match the type `:tool_use`, and read `input` from the block.

```ruby
message = stream.accumulated_message  # waits for the end of the stream
message.content.each { |block| puts block.input if block.type == :tool_use }
```